**Web search as optional context for an AI policy**

Web search is optional context when Claude drafts an AI policy for a nonprofit. With it enabled, Claude can gather nonprofit AI governance best practices, common policy frameworks and sector-specific considerations before writing the customized policy. It differs from uploading the organization's existing policies, which Claude Academy's "Generate an AI policy" use case lists as required context.